A painting contractor recorded his meeting with a condo association and wants a quote that shows he listened. What in the conversation is worth pulling out?

The proposal-builder skill in Anthropic's Small Business plugin tells Claude to look for five things in a call transcript:

- **Direct quotes about what they want.** These are reused in the proposal, because customers recognize their own phrasing and it signals they were heard.
- **Constraints mentioned in passing.** "We can only get in after 6" is a cost driver that never appears in a scope list.
- **Who actually decides.** "I'll need to run it by the board" changes the timeline and the follow-up.
- **Budget signals,** meaning anything said about money.
- **Complaints about the last vendor,** which the proposal should quietly address.